**Where `[DEFAULT]` markers in a corporate-legal config come from**

A config in which only the user's role, practice setting, integrations and active modules are filled in, with `[DEFAULT]` markers on everything else, is the result of a deliberately short setup. It is what Claude writes when a user takes the quick start path of the cold-start-interview skill in the corporate-legal plugin, part of Anthropic's anthropics/claude-for-legal repository. Role, practice setting and integrations make up Part 0 of that interview, and apart from module selection nothing further is asked on this path.